Prophecy DataGPT, Prophecy's plugin for Claude, takes on the data work that sits behind a business answer, according to the company. That work means pulling, cleaning and joining messy data across systems. Prophecy says the plugin does it end to end, starting from raw data and finishing with analysis and reports, and that the user never has to leave the Claude conversation.